The budget on a Claude Managed Agents (beta) session is stated in cents: an amount of "500" is $5. It matters most when the agent has dynamic workflows on, meaning it can write programs that run many agents in phases as a background workflow run. Each of those agents uses tokens, not just the one that started the run. Set a session budget whenever workflows are enabled, and remember that they are enabled by default on the `multiagent_20261001` type.